An accounting firm partner is offering a bookkeeper a role split between home and the office, and she wants the basic facts of the job laid out so nothing is ambiguous. The offer letter template in the job-post-builder skill of Anthropic's Small Business plugin puts them in a table headed Position Details, with seven rows:

- Position Title, which the field reference says is the exact title as posted
- Department
- Reports To, giving the manager's name and title
- Employment Type: Full-Time or Part-Time
- FLSA Status: Exempt or Non-Exempt
- Start Date
- Work Location: an office address, Remote, or Hybrid

For a hybrid role, the template says to specify days on-site if applicable, so the partner writes those days into the last row. FLSA status is a US term; outside the US it stands in for the equivalent local term.